Seeing what sub-tasks say during a non-interactive Claude Code run became possible in version 1.0.17, when `-p` (print) mode started to emit their messages. The property to look for on them is `parent_tool_use_id`. Streaming output in that mode is older, dating from version 0.2.66, and the flag that requests it is `--output-format=stream-json`.